Some values on a Claude API user profile come from Anthropic rather than from you, so the body you send to `POST /v1/user_profiles` should omit them. Any restriction or ban that Anthropic currently has open on the user profile appears in `enforcement_status` and `enforcement_actions`. The end customer's standing in Anthropic programs, the Cyber Verification Program being one, appears in `programs`, a field that request attribution doesn't use.